**Does the conversation pause while a Claude Code subagent works?**

Whether you can keep working while delegated work proceeds depends on how Claude Code runs the subagent, the separate assistant doing that work. If the main conversation is held up until the task is done, and you receive the permission prompts as they arise, the subagent is in the foreground. If the task advances alongside your own work, it is a background subagent.